Geography will determine access to Claude Fable for customers running Claude in their own data centers, according to Anthropic's AWS re:Invent announcement. For Claude Opus, Claude Sonnet and Claude Haiku models, Anthropic said simply that customers will have access. These statements on model availability apply to the on-premises offering whose infrastructure AWS deploys and operates, Claude via AWS AI Factories.